The Compliance API does not work as an undelete tool. Four kinds of removed content are out of its reach: content deleted through the Compliance API itself, chat content that users delete in claude.ai, remote sessions (sessions that ran in the cloud) that have been deleted, and content removed by the organization's retention policy. None of its endpoints can bring these back. An organization that needs to keep a chat, file, or remote session transcript has to export it while the content still exists.